**Q: Which multi-agent pattern does Claude Code use?**

Claude Code uses orchestrator-subagent, according to Anthropic's April 10, 2026 article on multi-agent coordination patterns. In that pattern, a lead agent handles some work directly and delegates other work to helper agents called subagents. Claude Code's main agent writes code, edits files and runs commands itself. When it needs to search a large codebase or investigate independent questions, it dispatches subagents in the background, so work continues while results stream back. Each subagent operates in its own context window and returns distilled findings. That arrangement keeps the orchestrator's context focused on the primary task while exploration happens in parallel.